**Q: I'm nervous about running `/clear` in Claude Code. Does it wipe my conversation and my prompt history for good?**

No on both counts. `/clear` begins a new session, but the conversation from the session you left is preserved, and you can resume it.

Your prompt history stays available too, and what changes is the order. After `/clear`, Up-arrow recall offers the prompts from the new session first, followed by those from earlier sessions of the same project. If you've typed two prompts since clearing, for example, you'll step through those two before reaching anything you typed before the `/clear`.